When a Claude account's address ends in @privaterelay.appleid.com, logging in on a new device means typing that relay address, choosing "Continue with email," and clicking the "Sign in with Claude.ai" link in the forwarded message. This works on Claude, Claude Desktop and Claude Mobile. A missing email calls for confirming that forwarding is turned on and points to an accessible inbox. The forwarding destination is set in Apple's Hide My Email settings.